# Lecture Notes: Two Moments for Reasoning in a Claude Tool Turn

Start from the unit of work. On the Claude API, an assistant turn lasts until Claude gives its full response, even when that takes several requests. A user message carrying tool results extends the turn instead of starting another.

```text
User:      What's the weather in Paris?
Assistant: [moment A] [tool_use: get_weather]
User:      [tool_result: 20°C, sunny]
Assistant: [moment B] [text: It's 20°C and sunny in Paris.]
```

This is one turn made of two requests. Moment A precedes the first call, and moment B follows a result. The thinking type decides what can fill each.

**Adaptive thinking** is conditional at both points. Claude reasons at A if the request calls for it and at B if the result does. Reasoning at B is available on every model that has adaptive thinking.

**Extended thinking**, which is deprecated, fills A every time. It reaches B only with a beta.

**`"between_tools"`** puts no reasoning at either point. After a result, progress updates come back with text.

**`"disabled"`** returns no thinking at A or at B.

One more term belongs here. Interleaved thinking concerns the placement of thinking blocks around tool calls, and placement is all it alters. A chain of calls is possible in its presence or its absence, so a multi-step agent does not need it merely to reach a second tool. Its scope includes both client tools and server tools. In the server-tool case, a single response can hold several calls with thinking blocks between them.